**Why a Claude Code plan prompt may not mention auto mode**

Two session conditions change what you see when Claude presents a finished plan in Claude Code's plan mode. A session that can't use auto mode, the mode in which a classifier reviews actions, shows **Yes, auto-accept edits**. A session launched with bypass permissions enabled shows **Yes, and switch to BYPASS PERMISSIONS (no further prompts) for this session**. Both labels are replacements for the same entry in the list, which otherwise reads **Yes, and use auto mode**.